**Textbook passage: anatomy of the three-request self-test for preserved thinking**

On Claude models with preserved thinking, such as Claude Fable 5.2, Claude Opus 5.5 and Claude Haiku 5.5, the `signature` on each `thinking` block records the `system` prompt, the `tools` and every earlier message. When the transcript is sent back, the API recomputes that record and requires a match. A count of broken conversations means little until the API has been seen reporting a break that someone caused deliberately. The `--self-test` flag of the Python script `drop_block_probe.py` supplies that demonstration in three requests.

| Request | What it sends | Expected result |
|---|---|---|
| 1, mint | A one-turn conversation | A thinking block |
| 2, honest replay | That block, unaltered, as turn two | `input_transformations: []` |
| 3, edited replay | That block, with the first user message changed | One `{"type": "thinking_dropped", ...}` entry with `reason: "prefix_binding_mismatch"` |

On the Claude API, the third response also carries a diagnosis header that names `pattern=first_message_rewritten`, which identifies the shape of the edit.

A mismatch can end in either of two ways: the reasoning after the edit point is dropped, or the request fails. The self-test has one command for each outcome.

```text
python3 shared/preserved-thinking-migration/drop_block_probe.py --self-test --model <the target model id> --yes
python3 shared/preserved-thinking-migration/drop_block_probe.py --self-test --model <the target model id> --yes --mode error
```

The first command looks for the `thinking_dropped` entry shown in the table. Adding `--mode error` changes the expectation for the edited replay to a 400. These controls are in beta, under the value `thinking-binding-controls-2026-08-01`. Run the test with a test key rather than against production traffic, and keep both replay responses for the migration report.